Ingrid's team at a publishing house uses Server-to-Server OAuth for its Zoom integration. She wants her backend to learn which permissions an incoming token carries.

The Authorization Patterns reference in the Zoom plugin for Claude handles this case in its example `getTokenInfo` function by decoding the token as a JWT, whose parts are separated by dots:

```javascript
const parts = accessToken.split('.');
if (parts.length === 3) {
  const payload = JSON.parse(Buffer.from(parts[1], 'base64').toString());
  return {
    scope: payload.scope || '',
    exp: payload.exp,
    aud: payload.aud
  };
}
```

The function splits the token on `.`. If there are exactly three parts, it base64-decodes the second part, parses it as JSON, and returns `scope`, `exp` and `aud`. A missing `scope` becomes an empty string. This path is meant for Server-to-Server OAuth; for User OAuth tokens, the reference says scopes must be stored during the token exchange.